Hannah, a DevOps engineer, is drafting a configuration template for a Zoom Contact Center integration. A colleague suggests adding lines for the access token and for the identifier of a customer session he saw during testing, and she is unsure whether those belong there. The contact-center skill of the Zoom plugin, in Anthropic's knowledge-work-plugins repository, puts them in a different category.

It classes two things as runtime-only values: `ZOOM_ACCESS_TOKEN`, and the contact/session IDs issued by Contact Center runtime APIs. Runtime-only means that they belong to the running application. The skill lists them apart from its table of standard `.env` keys, which covers settings such as `ZOOM_CLIENT_ID`, `ZOOM_CLIENT_SECRET` and `ZCC_CHAT_ENTRY_ID`, each with a place in Zoom Marketplace or Contact Center where it can be looked up. Following that split, Hannah builds her template from the standard keys and leaves the token and IDs to runtime.